**`BetaMemoryTool20250818StrReplaceCommand` (Claude Platform, beta Messages API)**

`BetaMemoryTool20250818StrReplaceCommand` is the `str_replace` command of the memory tool in the beta Messages API. It takes three strings besides the `command` identifier. The `path` names the file in which text should be replaced. The `old_str` value is the text to search for and replace, and `new_str` is the text to replace it with.

```json
{
  "command": "str_replace",
  "path": "notes/plan.txt",
  "old_str": "Draft the outline",
  "new_str": "Review the outline"
}
```